A freelance copywriter named Ines has one afternoon budgeted for a travel agency's website. Many of its pages show up often in Google results but are rarely clicked, and she needs to decide which headlines to rewrite first. In the Claude marketplace on claude.com, the plugin Google Search Console – Automations.app includes a skill for this, gsc-ctr-opportunities. CTR is click-through rate, and the skill prioritizes Search Console entries that combine high impressions with low CTR. It works at the level of whole pages or of query–page pairs, meaning a particular search query matched with a particular page. It then drafts improvements to titles or snippets, and the listing describes these drafts as testable. The plugin's skills are read-only, so Ines gets a priority order and draft wording to try.